# Keeping the client secret at the token endpoint

During code review of a Rust hotel-booking chatbot, a teammate looks at the function that fetches OAuth tokens for the company's Claude gateway. That request carries the client secret. She asks what happens if the sign-in server answers by sending the request on to a different address.

The chatbot uses the Anthropic Rust SDK (beta), whose `credentials()` builder method takes an async function that fetches access tokens. When that function uses the `oauth2` crate, build the HTTP client for the token request with redirects turned off, so the client secret isn't sent on to another address:

```rust
use oauth2::reqwest::{self, redirect};

let http = reqwest::Client::builder()
    .redirect(redirect::Policy::none())
    .build()?;
```

Inside the function given to `credentials()`, pass this client to the exchange with `request.request_async(&http).await?`, where `request` comes from `exchange_client_credentials()`.